A machine learning engineer at a retail chain already had her agent reading through the company's Dataiku work. Her next question was whether it could go further and help make new pieces inside a project, instead of only reporting what was there.

The Dataiku Headless plugin, made by Dataiku and published in the Claude plugin marketplace, covers this second job. Its listing says the plugin lets an agent "drive Dataiku Cobuild to build project-level assets." The building goes through Dataiku Cobuild, with the agent driving it, and the stated scope is assets at the level of a project.

So the plugin has two sides in the listing. Typed MCP tools let the agent inspect projects, datasets, recipes, ML, and agents, while Dataiku Cobuild is what the agent drives when the engineer wants project-level assets built.